**1M context option for gateway-discovered models**

The 1M context option was added to the Claude Desktop model picker for gateway-discovered models in v1.24012.0, released on 2026-07-21, on third-party (3P) deployments. A gateway-discovered model is one the app learns about from the deployment's gateway. The option appeared when the model reported the capability in `/v1/models`. No entry in the `inferenceModels` configuration key was required for it.